**Q: We named our Helm install `tunnel-eu`. Will the compromise-response commands for Claude Enterprise MCP tunnels work if I paste them unchanged?**

**A:** Edit them first. Unless a step says otherwise, the Helm commands are written for `values.yaml` and the install name `mcp-tunnel`. An install with another name substitutes that name for `mcp-tunnel` in each of its steps and commands, including those in related procedures that the response links to. For example, the standard line

```bash
helm uninstall mcp-tunnel -n mcp-tunnel
```

becomes this for your install:

```bash
helm uninstall tunnel-eu -n tunnel-eu
```

That line is one of the commands that stop the stack, so run it only after the Owner has archived the tunnel.